Ten minutes ago, Rajesh started a big background job in Claude Code, and his prompt came straight back. Now he wants to know how far along it is and what the helpers have turned up.

The job is a dynamic workflow, a script that orchestrates many subagents in the background, and one command opens its progress view:

```text
/workflows
```

If a list of runs appears instead of the view, Rajesh selects the run he started and presses Enter. The progress view shows each phase of the workflow with its agent count. Drilling into a phase shows the agents in it and what each one found, so he can read individual results before the run ends.

The same command works for the bundled `/deep-research` workflow and for workflows Claude writes for his own tasks.